The agentic loop, written by hand against the Claude API, is a `while` loop on `stop_reason`. As long as the value is `"tool_use"`, the code runs the requested tools, appends the assistant response and the tool results to `messages`, and calls the API again. In this Python SDK version, `response` starts as the first API reply and `run_tool(name, tool_input)` is the developer's own dispatch function:

```python
while response.stop_reason == "tool_use":
    tool_results = []
    for block in response.content:
        if block.type == "tool_use":
            result = run_tool(block.name, block.input)
            tool_results.append({
                "type": "tool_result",
                "tool_use_id": block.id,
                "content": json.dumps(result),
            })

    messages.append({"role": "assistant", "content": response.content})
    messages.append({"role": "user", "content": tool_results})

    response = client.messages.create(
        model="claude-opus-5-6",
        max_tokens=1024,
        tools=tools,
        messages=messages,
    )
```